**Deletion requests when several Claude accounts share an email address**

An account deletion request for consumer Claude (plans such as Free, Pro and Max) has to identify its targets when more than one account is associated with the same email address. In that case the user needs to specify, at the time of making the request, which of the accounts should be deleted. Since deleting a Claude account is permanent and ends access to saved chats, the user should name the intended accounts carefully.